**Is x = 1024 a valid click on a 1024-pixel-wide display?**

No. In the bounds test below, `x` must be at least 0 and strictly less than `display_width`, and `y` follows the same rule for `display_height`. An application executing Claude's computer use actions should check safety and validity first, so a `left_click` at (1024, 300) on a 1024x768 display yields `False, "Coordinates out of bounds"`, while anything else that passes yields `True, None`. The Python helper is `validate_action`:

```python
display_width, display_height = 1024, 768


def validate_action(action_type, params):
    if action_type == "left_click" and "coordinate" in params:
        x, y = params["coordinate"]
        if not (0 <= x < display_width and 0 <= y < display_height):
            return False, "Coordinates out of bounds"
    return True, None
```